**Claude-generated file endpoints (Compliance API)**

A Claude-generated file, in Anthropic's Compliance API, is a file that the assistant created via tool use. Two endpoints address such a file by `claude_gen_file_id`:

```
GET /v1/compliance/apps/chats/generated-files/{claude_gen_file_id}
GET /v1/compliance/apps/chats/generated-files/{claude_gen_file_id}/content
```

Get Claude-generated file metadata, the first path, returns the file's metadata. Download a Claude-generated file, the second path, downloads its binary content.